`v2.5.0 (37500)` is the internal version of the Zoom Video SDK package `zoom-video-sdk-android-2.5.0.zip`. That package is the basis for the Android Video SDK versioning reference shipped with the Zoom plugin for Claude, a partner-built plugin for planning, building and debugging Zoom integrations, kept in the anthropics/knowledge-work-plugins repository on GitHub.